**Enable for your team** is the toggle in Organization settings > Claude in Chrome that switches the Claude in Chrome browser extension on or off for an entire Team or Enterprise organization. Before turning it on, an owner should read the Help Center article "Use Claude in Chrome safely", which explains the risks of browser-based AI, including the prompt injection classifiers, the safeguards in place and the risks that remain.